A language school's developer is building a dropdown so that coordinators can choose how talkative Claude is in each Slack channel. The labels should match what staff already see in claude.ai.

The dropdown maps to `reply_mode` in the Claude Tag API (beta, for Claude Enterprise organizations only). The value is an object with a `type`, and four types exist:

| `type` | Label in claude.ai |
| --- | --- |
| `automatic` | **Respond automatically** |
| `mention_only` | **Only when @-mentioned** |
| `always_awake` | **Always awake** |
| `thread` | **Start a thread session for every top-level message** |

An Update Slack Channel request carries the choice like this:

```json
{"settings": {"reply_mode": {"type": "mention_only"}}}
```

A bare string in place of the object returns `400`. The dropdown should also allow for refusals, because `always_awake` might not be available in a channel and `thread` might not be available to the organization.